**`thread_not_found` with async tools**

`thread_not_found` is a 404 error that the Claude Messages API can return on a message thread when a request with async tools sends a tool result. A request uses async tools if it has the wait tool, a running result, or a late result. The 404 is possible in addition to the 400 `invalid_request_error` responses that the API returns for invalid async tool requests.